**Where to find the steps for moving a TypeScript project to SDK version 1**

A developer who wants to move a project up to version 1 of Anthropic's TypeScript SDK needs upgrade instructions, and the migration notice in the `anthropics/anthropic-sdk-typescript` repository does not supply them. That notice is a single sentence pointing elsewhere. The instructions to follow are kept in the Claude API docs, in the migration guide, so the upgrade to version 1 should start there.